Adspirer Search Ads is a plugin for Claude, made by the company Adspirer. It lets a user run search advertising campaigns from within Claude on two platforms: Google Ads and Microsoft Advertising, which is also known as Bing Ads. The plugin works through Adspirer's hosted Search Ads MCP (Model Context Protocol) server, so the campaigns are operated by way of a server that Adspirer itself hosts.